One client of a deal lawyer insists on terms that depart from how her practice normally negotiates, and she wants that recorded for this engagement without changing her usual positions. The matter-workspace skill in the corporate-legal plugin, part of Anthropic's claude-for-legal repository, provides a place in its `matter.md` template, the file that describes a single matter. The section is "Matter-specific overrides", defined as "Any deviation from the practice-level playbook that applies to this matter and only this matter."

The template's illustrative examples cover a limitation-of-liability (LoL) cap, tone and governing law:

```markdown
- [e.g., "LoL cap: client requires 24 months, not house standard 12."]
- [e.g., "Tone: relationship-preserving — counterparty is a strategic partner."]
- [e.g., "Governing law: must be English law, not Delaware."]
```

The intake interview run by `/corporate-legal:matter-workspace new <slug>` asks about these overrides.